# Worked example: reviewing an AI-built clinic screen

A learner in Claude Academy's "AI Fluency for Builders" course has rebuilt a clinic wait time app with AI. She reviews it with the four criteria from the lesson "Discernment for user experience". The findings below are illustrative; the questions come from the lesson.

| Criterion | Question it asks |
|---|---|
| Clarity & Mental Model | Would a clinic admin recognize the language and patterns in the output? |
| Information Hierarchy | Do users see the most important information first? |
| Accessibility | Does the interface pass color contrast, screen reader and keyboard navigation checks? |
| Feedback & Error Handling | Are user actions acknowledged, and is the user told what to do when something goes wrong? |

**Clarity & Mental Model.** One column is labeled "Entity status". The intended user in this exercise is a clinic admin, who would not use that phrase, so she marks the label as a failure.

**Information Hierarchy.** A welcome banner fills the top of the screen, and the current wait time sits below it. The wait time matters most, so the order is wrong.

**Accessibility.** She runs all three checks. The screen reader check passes. Pale gray text fails on color contrast, and the refresh button cannot be reached from the keyboard.

**Feedback & Error Handling.** This criterion has two parts, and she tests both. Saving a new wait time produces no visible acknowledgment. When loading fails, the screen shows the word "Error" and gives no next step.

Her review ends with findings recorded under each of the four headings.